**Dropping the cap from a terminal or an SDK**

To free a Claude Managed Agents (beta) session from its budget, the update has to carry a null value for the budget field. On the command line, that is the CLI flag `--budget null`. A Ruby program passes `budget: nil`, C# sets `Budget = null`, TypeScript sends `budget: null`, and Python uses `budget=None`. All of them correspond to `"budget": null` in the request. There is no way back, because a removed budget can't be re-added to that session.